**I asked Claude Opus 5.6 how long a refactor would take my engineers, and the estimate looked off. It also dove into tools with no plan. Is something broken?**

Both match how Claude Opus 5.6 behaves. Its time estimates usually assume that the model itself does the work, so when people will do it, state that in the prompt, for example by saying that your engineers will carry out the refactor. Compared with Claude Opus 5.5, Claude Opus 5.6 can also start calling tools before it states a plan. Two more differences from Claude Opus 5.5 are worth checking as you review your prompts: Claude Opus 5.6 writes more concisely, and it can read more on research tasks.